Ask for a calculation or for some code to be run in Claude's official chat interface, and Claude chooses by itself to use an available capability such as JavaScript execution so that the result is accurate. The decision to make that call comes from the model. Among the three core Model Context Protocol (MCP) primitives, this behavior illustrates tools, the model-controlled one.